**Beginner here. My Claude Managed Agents coding agent gets stuck on design choices. Can it ask a stronger model halfway through a task, and how would it know when?**

Yes, through an advisor. In Managed Agents (beta), an advisor is a model that the session's primary thread can consult in the middle of a turn for strategic guidance, such as planning an approach, moving past an obstacle or reviewing work before finishing. The system prompt can say when to use it. With the Python SDK:

```python
agent = client.beta.agents.create(
    name="Backend engineer",
    model="claude-sonnet-5",
    system="You implement backend features end to end. Consult the advisor before major backend design decisions.",
    multiagent={
        "type": "multiagent_20261001",
        "advisor": {"type": "enabled", "model": "claude-opus-5-6"},
    },
)
```

Only the primary thread can consult the advisor; subagents can't. Advisor models aren't offered on Amazon Bedrock.